More frequent and thorough safety checks across a growing set of renewable energy assets became possible once audit time fell by 99%, according to a case study from Anthropic. In concrete terms, a two-week audit report now takes about an hour to generate. The change followed the integration of Claude on Google Cloud into audit processes at the energy company AES.